At a co-working space, the member assistant has a routine for booking meeting rooms that rarely gets used. Its author explained when to apply it in a paragraph halfway down the instruction file, assuming Claude sees the whole text from the start.

Agent Skills load differently. At startup, only the `name` and `description` from each Skill's YAML frontmatter go into Claude's system prompt. The body of `SKILL.md` and the Skill's other files are not pre-loaded. Claude reads them from the filesystem with bash Read tools when they are needed.

Claude uses those two fields to decide whether to trigger the Skill, so the what and the when belong there:

```markdown
---
name: booking-meeting-rooms
description: Books and reschedules meeting rooms. Use when a member asks about room availability or reservations.
---
```

The detailed booking steps can stay in the body.